**Briefing: observability platforms for enterprise agents**

*Based on Anthropic's article "Don't let infrastructure slow down your agent build," December 14, 2026.*

**Purpose.** Each agent run yields a transcript of every tool call, what came back and what the agent decided next. An observability platform supplies a schema for processing these transcripts and can write them to durable, searchable storage, together with the test case or real-data ID and the versions of everything that produced them. The article holds that without it, a failure in evals or production can be neither explained nor fixed.

**Reviewers.** Domain experts review the agent's work here. In the article's invoice example, engineers can't judge whether an exception was resolved correctly, and experts won't read raw JSON.

**Field evidence.** On one engagement by Anthropic's forward deployed engineers, an agent was getting cases wrong while its summaries reported only that some data wasn't available. Traces revealed that the tool fetching the data failed on every call because an input key needed to be trimmed. One line of code fixed it.

**Further use.** Many agents Anthropic deploys use a self-improving loop. A second agent searches many transcripts for common failure modes, converts the most important into evals, and hillclimbs on them, meaning it iterates against those targets by adjusting the first agent or its architecture. Some evals should stay outside the loop as a holdout set, which shows whether the agent is improving or overfitting.

**Approvals.** Transcripts hold whatever the agent read, so compliance will want to decide where they are stored, who can open them and how long they are kept. Because the review page displays the same records, it has to be hosted inside the company network, with single sign-on and a deployment approval.